To learn what one token was worth at a given moment in TRES Finance, a caller supplies the platform, an asset identifier such as a contract address, the currencies wanted and, optionally, a timestamp:

```json
{
  "platform": "ETHEREUM",
  "assetIdentifier": "0x...contractAddress",
  "currencies": ["USD"],
  "timestamp": "2020-11-24T09:01:26Z"
}
```

The answer has `assetClassId`, `symbol` and `prices`, the last being an object with lowercase currency keys such as `{"usd": 0.015}`. The GraphQL query that accepts these variables is `getStatelessPricing`, which the tres-cost-basis skill of the TRES Finance plugin for Claude Code gives for single-asset lookups.